No translation table is needed to tie the announcement, the text fragments and the finished version of a previewed reply together in Claude Managed Agents event deltas (beta). All three hold one shared value, and once the finished version is delivered, the connection sends nothing more under that value. The fields to compare are `event_start.event.id` for the announcement, `event_delta.event_id` for each fragment, and `id` on the buffered `agent.message`.